"Cold start vs. context" is a probe in Claude Academy's AI Capabilities and Limitations course that measures how much context improves an AI model's output. Beforehand, write two or three lines defining what "good" looks like, clearly enough that a stranger could evaluate it. Run the bare request with zero context and save the output. Next, open a fresh conversation and run the same task with a style guide, past example, or constraints supplied upfront. Compare both outputs against the definition to see the gap.